Hannah, a market researcher, sits in on Zoom focus groups hosted by client companies, and with their permission she wants transcripts and analytics without an extra name in the attendee list. The Zoom plugin in Anthropic's knowledge-work-plugins repository recommends an RTMS bot for this kind of work. RTMS means Real-Time Media Streams, and such a bot is an invisible, read-only service that subscribes to meeting media over WebSockets. The plugin names its use case as passive transcription and analytics, and it lists four reasons to choose it: you only need to observe or transcribe, you want minimal resource usage, you prefer invisible operation, or you are processing external meetings (with permission). The permission condition applies to Hannah, since her clients host the meetings. An RTMS bot cannot interact, which suits a job that only involves listening.